Listing rising usage and an executive sponsor's departure side by side, with no judgment about which matters more, leaves the health of account A-2201 unresolved. In the Agent SDK workshop's account-intelligence breakout from Anthropic, the agent instead sets one signal against the other. The prompt element responsible is "Don't just summarize — interpret", which appears in the starting `SYSTEM_PROMPT` in `config.py` with the full wording "Don't just summarize the data — interpret it."